`/weekly-marketing-sales-summary` is a command in the Windsor.ai for CRM & Pipeline plugin, which is listed in the Claude marketplace. It compares the last 7 days against the 7 days before on five measures: ad spend, leads, new deals, won deals and won revenue.

```
/weekly-marketing-sales-summary
```